**Showing Claude the page, and telling it where it landed**

To give Claude a picture of the browser, a custom driver's `screenshot` or `zoom` action returns a value that arrives as a single image block. That value is a `BetaScreenshotResult`. Navigation is reported as text instead: Claude gets the URL, the title and the HTTP status in the form `Navigated to {url} — {title} (HTTP {status})`, produced from the `BetaBrowserNavigateResult` that `navigate` returns. Both types are used with the browser toolset class, a beta feature of Anthropic's Python and TypeScript SDKs.